**Next steps when the loading message persists**

The message "This attestation may have a comment that couldn't be loaded." can survive a reload of claude.ai's Security posture page. When it does, the warning against clearing the attestation still applies, because a clear deletes any comment permanently. Contact your Anthropic account team. Also ask another member who can attest whether the message appears for them, which helps separate the possible causes.